**Accepting a company token service in a Google Cloud credential file**

A Google Cloud credential file may name a host that isn't Google's, such as a token service your company runs. For Claude Code v2.1.341 or later to accept that host, add it to `CLAUDE_CODE_GOOGLE_CREDENTIAL_HOSTS`, using the form `host` or `host:port` and separating multiple entries with commas. Nothing other than your company's token service belongs in the list. There are two places to define the variable: endpoint-managed settings, or the environment from which Claude Code is started.